# Worked example: reading a Claude Code rollout from the activity feed

An administrator queries the Claude Compliance API (`GET /v1/compliance/activities`) and arranges these activity types from oldest to newest:

1. `org_claude_code_desktop_enabled`
2. `org_claude_code_data_sharing_disabled`
3. `org_claude_code_managed_settings_profile_created`
4. `org_claude_code_managed_settings_assignments_updated`
5. `org_claude_code_managed_settings_mode_updated`
6. `org_claude_code_managed_settings_profile_updated`
7. `org_claude_code_zero_data_retention_disabled`

Entries 1 and 2 are simple toggles: Claude Code Desktop was enabled for the organization, and Claude Code data sharing was disabled. Their opposites are `org_claude_code_desktop_disabled` and `org_claude_code_data_sharing_enabled`.

Entry 3 shows a new managed-settings profile. Entry 4 shows that the assignment list was replaced. That list ranks user groups against settings profiles and may name a catch-all profile for users in no listed group.

Entry 5 is the serving-mode switch. Claude Code managed settings are served either as one organization-wide settings document or as group-based profiles, and this single type covers a switch between them. The type name does not state the direction.

Entry 6 has two possible meanings: the profile was renamed, or its settings document was replaced. Like entry 3, it references contents by identifier and version only, so the administrator cannot read the settings document from either record. Had the profile been deleted, the type would be `org_claude_code_managed_settings_profile_deleted`.

Entry 7 identifies the actor's role as well as the effect. A primary owner disabled zero data retention for Claude Code, and the organization's data retention settings now determine how Claude Code content is retained.